**Alerts tag (Zoom Phone API)**

The Alerts tag of the Zoom Phone API contains 5 operations on alert settings, as listed in the Zoom plugin's Phone reference. On the collection path, GET lists alert settings with a paging query and POST adds one. On the path that takes an `alertSettingId`, GET, PATCH and DELETE get, update and delete a single setting.

```
GET    /phone/alert_settings
POST   /phone/alert_settings
GET    /phone/alert_settings/{alertSettingId}
PATCH  /phone/alert_settings/{alertSettingId}
DELETE /phone/alert_settings/{alertSettingId}
```